`fto-triage`, the freedom-to-operate skill in Anthropic's ip-legal plugin, supplies wording for Claude to use when non-US jurisdictions are in scope: "This analysis uses the US claim-charting framework. A product manufactured in China and sold in the EU needs CNIPA and EP analysis, not a US claim chart. I can flag the issues a US analysis surfaces, but the infringement and validity calls require [jurisdiction]-specific review." CNIPA handles patent examination in China.